**I installed Claude Desktop quite a while ago and haven't touched it since. Can I use Cowork projects on that install, or do I need something else?**

Update it first. Projects in Claude Cowork, the workspaces that group related tasks with their own files, context, instructions, and memory, require the latest version of Claude Desktop. An older install doesn't meet that requirement.

You can update the app at claude.com/download, and the same page is where you download Claude Desktop if you don't have it yet. Your plan matters too: on desktop, Claude Cowork is available on all paid plans, which are Pro, Max, Ultra, Team, and Enterprise.